**Questions and Answers on Zoom AI Companion Integration**

*Where does this guidance come from?*
It comes from the Zoom plugin, a Claude plugin found under `partner-built` in Anthropic's knowledge-work-plugins GitHub repository. Among its use-case guides is "AI Companion Integration", which deals with connecting to Zoom AI Companion for meeting summaries, transcripts and AI-powered features.

*Why might a standard user be unable to read a meeting summary?*
For the endpoint `GET /v2/meetings/{meetingUUID}/meeting_summary`, the guide notes that an admin role is required, so standard users may not have access.

*What fixes permission problems?*
The guide's remedy is to make the app admin-managed.

*Does the meeting UUID need special handling in the URL?*
It does when the UUID begins with a slash. Such a value has to be URL-encoded twice, whereas the example code encodes every other UUID a single time:

```javascript
const encodedUUID = meetingUUID.startsWith('/')
  ? encodeURIComponent(encodeURIComponent(meetingUUID))
  : encodeURIComponent(meetingUUID);
```

*When is a direct REST call the right approach?*
The guide points to the plugin's **zoom-rest-api** skill when a project needs deterministic backend jobs, strict retry behavior and explicit control over endpoints.

*When does zoom-mcp fit better?*
The **zoom-mcp** skill is the guide's choice for an AI system that has to discover Zoom tools and invoke them dynamically.

*Can the two be combined?*
They can, and the guide recommends doing so for an architecture that requires stable API automation as well as AI-driven retrieval and assistance.